A Claude Enterprise member with no spending ceiling and a member restricted to included usage are opposite cases, and a near-limit check has to tell them apart. The restricted member should be handled as already at-limit, whereas the unlimited one has no cap to approach. In the Spend Limits API, the `amount` field returned by `GET /v1/organizations/spend_limits/effective` distinguishes them: it holds `"0"` for included usage only and `null` for unlimited.